**I haven't created `values.yaml` or `docker-compose.yaml` yet. How am I supposed to set the proxy address?**

*Brand-new Claude Enterprise MCP tunnel, and our network sends outbound traffic through an HTTP forward proxy.*

For now you skip that step. The `HTTPS_PROXY` address lives in the install's own files, `values.yaml` for Helm or `docker-compose.yaml` for Docker Compose, so there is nowhere to put it until they are written.

The rest of the forward proxy preparation still comes first. On a new install, do it before you begin the Helm or Docker Compose setup: get the address of a proxy that allows the stack's connections to Anthropic and, if the proxy intercepts TLS, decide what it inspects. If the files already exist, as with a running stack or a failed setup, edit those.